A credit memo review at Wei's electronics company ran two months late, so errors were caught only long after posting. Wei, the assistant controller, asks whether this counts as a formal problem.

The audit-support skill in Anthropic's finance plugin (knowledge-work-plugins repository), which supports SOX 404 work, defines the term he needs. A deficiency in internal control exists when the design or operation of a control does not allow management or employees, in the normal course of performing their assigned functions, to prevent or detect misstatements on a timely basis. Timeliness is part of the definition, and a flaw in either design or operation qualifies.

Three questions then guide the evaluation. How likely is it that the control failure could result in a misstatement? How large is the potential misstatement? Does a compensating control mitigate the deficiency?